Work on a proposed AI use case is split between two skills in the ai-governance-legal plugin of Anthropic's claude-for-legal repository. The deep work belongs to the aia-generation skill, named for the AI impact assessment (AIA). The lighter front-end job, which is to classify the proposal, flag its requirements and route it, goes to use-case-triage, and the phrase that skill uses for its role is "a gateway, not a destination."